Printing Claude's reply piece by piece as it streams through Google Cloud takes a context manager and a `for` loop in Python. The loop reads text from the stream's `text_stream` attribute and writes each piece out immediately. In the example, `client` is an `AnthropicGoogleCloud` instance from the Anthropic Python SDK, and the method that opens the stream is `messages.stream`:

```python
with client.messages.stream(
    model="claude-haiku-5-5",
    max_tokens=1024,
    messages=[{"role": "user", "content": "Hello!"}],
) as stream:
    for text in stream.text_stream:
        print(text, end="", flush=True)
```